**Quick list: what can't be combined with a fallback credit retry?**

*Adding it to our design doc's limitations table.*

Fallback credit is the Claude Messages API beta (`fallback-credit-2026-07-01`) that makes a retry on another model cheaper after a refusal. It has two direct conflicts:

1. **`fallbacks`:** a retry that carries `fallback_credit_token` can't also set `fallbacks`. Leave it out of that request.
2. **Batch processing:** batches are excluded in both directions. A refusal in a batch doesn't return a token, and a batch request can't redeem one.

Your table should also have a row for Resumable Messages, since a request with `resumption` turned on can't send `fallback_credit_token`. In that case, the resumption token gives the same credit.